**Upgrade note: running Claude Managed Agents examples on an older Anthropic PHP SDK**

A project that installed the Anthropic PHP SDK some time ago may be on a version below 1.0.0. That matters for Claude Managed Agents, the beta feature whose resources the PHP client groups under its `beta` property as `$client->beta->agents`, `$client->beta->environments` and `$client->beta->sessions`. Each of the three has a `create` method.

The difference between versions shows up in the `::with()` calls, the static constructors that build typed parameter objects. Anthropic's PHP examples for Managed Agents are written for 1.0.0 and newer, where such calls leave out `type:`. Earlier releases require a `type:` argument on most `::with()` calls, so code copied from the current examples does not run unchanged there.

Two calls in the 1.0.0+ style:

```php
BetaManagedAgentsWebFetchToolConfigParams::with(enabled: false);

BetaManagedAgentsAgentParams::with(id: $agent->id, version: $agent->version);
```

The first turns the `web_fetch` tool off in an agent's tool configuration. The second is a value for the `agent` argument of `sessions->create`, and it identifies the agent by ID and by version. That argument also accepts the bare ID, `agent: $agent->id`, which involves no `::with()` call.

A PHP setup for Managed Agents consists of two Composer packages, the SDK and Guzzle:

```bash
composer require "anthropic-ai/sdk" "guzzlehttp/guzzle"
```

After installing, confirm that `anthropic-ai/sdk` is at 1.0.0 or later. A project that has to remain on an earlier release needs `type:` on most of its `::with()` calls, and the 1.0.0+ examples have to be adjusted accordingly.